**Our database keys look like `order:88123` and `jane@shop`. Can those go straight in as the identifiers when I submit a batch to Claude?**

Neither will pass. In Claude's Message Batches API, the identifier on each entry is `custom_id`, and it must match `^[a-zA-Z0-9_-]{1,64}$`: 1 to 64 characters drawn only from letters, digits, hyphens and underscores. The colon and the `@` fall outside that set, so convert the keys to something like `order-88123` or `jane_shop`, and make sure each one stays unique.

Every entry pairs that `custom_id` with a `params` object holding ordinary Messages API parameters such as `model`, `max_tokens` and `messages`. You create the Message Batch by passing the whole list of entries in the `requests` parameter.